**My app sometimes rewrites history and I haven't touched any thinking settings. Is catching the 400 enough?**

Catching it covers only half the cases. On Claude models with preserved thinking, rewriting earlier messages fails the prefix check for thinking blocks that follow the change. If your code isn't append-only (leaving earlier content untouched and adding updates only at the end) and `prefix_mismatch_behavior` is unset, you must handle two behaviors.

First, catch the 400 error. Second, watch for failing thinking that reached Claude without any error. That silent case can happen on Claude Fable 5.1, Claude Opus 5.5, Claude Sonnet 5.5, and Claude Haiku 5.5: the blocks are billed, and the model reasons from content that has since changed.